**ZDR is enabled per organization**

Zero data retention (ZDR), in its Legacy ZDR form, is turned on one organization at a time on the Claude API, Claude Platform on AWS, and Claude Models on Google Cloud (Anthropic managed). The customer's Anthropic account team must enable it for each new organization. Having ZDR on one organization does not automatically extend it to others under the same account.